**Our chat app tidies up old messages before each call, rewording some of them. We also pass thinking blocks back. Will that survive a move to Claude Opus 5.6?**

That combination can fail. On Claude Opus 5.6 (`claude-opus-5-6`), a Messages API request that sends thinking blocks back has to leave the conversation's earlier turns unchanged. Thinking blocks are the response blocks of type `thinking`. If your tidying step rewrites a previous turn in a history that includes them, the request can return a 400 error.

The rule applies whichever model you're migrating from, including Claude Opus 5.5, whose thinking and tool choice settings otherwise carry over. Before switching, find any code that edits earlier turns, and send those turns unmodified when thinking blocks go back to Claude Opus 5.6.